**Q: My understanding is that payroll-prep, the skill in Anthropic's Small Business plugin, judges overtime against each employee's own history instead of one company-wide number. Is that right?**

Yes. The overtime check compares a person with their own pattern. It fires when overtime rises above 125% of that person's trailing 4-period average overtime, meaning the average over their last four periods. It also fires on any overtime at all for someone who normally has none. A separate check covers total hours: when a schedule exists, hours more than 10% above it are flagged. The rules' sample overtime flag reads: "Dee logged 14.5 OT hours. Her four-period average is 2. That is 12.5 hours above normal, about USD 560 extra. Real, or a punch problem?"